Promotion and rollback are the same operation for a plugin in Claude Enterprise: each picks which version members are served. One call therefore handles both directions, a `POST` to the plugin's own path in the Plugins API, `POST /v1/organizations/plugins/{plugin_id}`. The method matters on this path, because sending `DELETE` to it deletes the plugin and sending `GET` only retrieves it.